# Three Zoom Cobrowse Scenarios Compared

The Zoom plugin in `anthropics/knowledge-work-plugins`, a partner-built Claude plugin, illustrates customer support co-browsing with three scenarios. Each uses the Zoom Cobrowse SDK, which lets an agent see a customer's browser and guide the customer with annotation tools. The pen tool highlights form fields, the rectangle marks important sections, and the pointer draws attention to specific elements.

**Complex form assistance.** A customer is struggling with a multi-step insurance application. The customer starts by clicking "Get Help," which generates and displays a PIN. Once the PIN is shared over a support call, the agent enters it, sees the form and highlights the next field. The SSN and medical information stay masked from the agent. The illustrative outcome is a form completed in 5 minutes versus a 20-minute phone call.

**Technical troubleshooting.** Here the customer cannot find account settings and initiates cobrowse from the help chat. The agent joins and shows the navigation path with the pointer. No screen sharing software is needed.

**Onboarding new users.** This case reverses who begins: the onboarding specialist starts the session and the first-time user joins via PIN. Annotations highlight key functions as the customer follows in their own browser.

To judge effectiveness, the plugin's guide names five key metrics: average session duration, issue resolution rate, customer satisfaction (CSAT), time saved versus phone support, and conversion rate, meaning form completion. Its sample code reports each session's figures, held in an object called `metrics`, with `analytics.track('cobrowse_session_completed', metrics)`.